An engineering director notices that some Claude Code sessions run for hours on migrations and audits and consume far more tokens than usual. He wants senior engineers to keep this ability and contractors not to have it. These runs are Claude Code dynamic workflows, which carry large engineering tasks from start to finish in a single session. They are on by default for the whole Claude Enterprise organization, and given their length and token use, admins should decide which roles get access.

For members on custom roles the capability is additive: a role must grant it before those members can use it. The director's admin turns on Claude Code dynamic workflows in the senior engineers' role and leaves it off in the contractors' role. A contractor who holds another custom role that grants it would still have access.